A freelance video editor built a small Claude Code plugin for renaming and sorting footage, and one colleague wants to try it this week. Setting up a catalog for a single person feels like too much work.

Claude Code lets him skip the marketplace (the JSON catalog that lists plugins for installation by name) entirely. All he needs is the plugin's folder: he sends that folder, or a `.zip` of it, and his colleague loads it herself.

Two limits come with this route. The only people who can install the plugin are the ones he actually sends it to. They also receive no automatic updates, since what they load is the exact copy they were given. If he fixes a bug next month, his colleague keeps running the old files until he sends her a fresh copy.